A prompt caching factor, in Anthropic's SWE-bench Pro analysis for the Claude Platform, expresses uncached cost as a multiple of metered cost. It is calculated from token counts recorded in Claude Opus 5.5 and Claude Sonnet 5.5 runs over 478 coding problems. The numerator charges every input token at the input price and leaves output tokens unchanged. The denominator is the cost as a customer's organization is metered, with a task's first request priced as a cache write.